**Is there a session-wide switch for previews?**

*My backend streams a Claude Managed Agents session with live text. My debug script, attached to the same session, sees only finished messages. Where's the toggle?*

There isn't one at the session level. In the event deltas beta, `event_deltas[]` applies to one stream connection, so your backend's opt-in does nothing for the script. A connection that didn't opt in shows buffered events with no `event_start` or `event_delta`, which matches what you see. Have the script ask for previews itself (Python SDK):

```python
with client.beta.sessions.events.stream(
    session.id, event_deltas=["agent.message"]
) as stream:
    for event in stream:
        print(event.type)
```

If the script connects after a model request has started, it receives no deltas for that in-flight event.